**Decision guide: can the bolna connector handle this request?**

Bolna is a voice AI platform whose agents make phone calls, and the bolna connector lets Claude manage those agents. A request to Claude falls into one of three cases.

**1. The request is to look something up.** The connector's read tools cover it if the question concerns one of these:

- which agents exist, or the details of one agent
- the call history, or the details and transcript of one call
- the list of call batches
- account info or the wallet balance

"Show me the full transcript of that call" and "How is this agent configured?" both belong here.

**2. The request is to change an agent.** The write tools handle three changes: creating an agent, updating an agent's prompts and settings, and deleting an agent. A user who reads a transcript and wants the agent's prompt reworded can have Claude do both steps, the first with a read tool and the second with a write tool.

**3. The request is to call, launch, buy or spend.** The connector cannot do these. It is unable to place calls, start batches, purchase phone numbers, or spend balance. "Create an agent and have it phone this number" is therefore only half covered: Claude can create the agent, but placing the call is beyond the connector. Likewise, asking to view batches works, while asking to start a batch does not.